**We've got an on-prem cluster with a sandboxed runtime that isn't gVisor. I thought self-hosted Claude Managed Agents was gVisor or nothing?**

Another sandboxed runtime is fine. On a Kubernetes cluster that isn't GKE, Amazon EKS, or AKS, the chart needs a RuntimeClass for gVisor or another sandboxed runtime. Set the platform to `generic` in `cma-values.yaml` and put the RuntimeClass name in `runtimeClass.name`:

```yaml
platform: generic
runtimeClass:
  name: <your-runtimeclass-name>
```

The cluster must also run the upstream Agent Sandbox controller with its extensions and a network plugin that enforces NetworkPolicy. For a starting point, look in `kubernetes/chart/examples/` in the release archive, which holds a complete values file for each kind of cluster.